The weekly-prep-brief skill in the Common Room plugin has a rule for sparse data. When Common Room returns little for a meeting's account or attendees, Claude is told to mark that meeting "Limited Data", show only what was returned plus any web findings, and say what is missing so the rep can check before the call. The instruction ends: "Don't fill the template; every fact must come from a tool call."